**Q: Old connectors in Claude: leave or remove?**

Remove the ones you no longer use. A Custom Connector links Claude to a remote MCP (Model Context Protocol) server, an internet-hosted service that exposes tools, prompts and resources. The recommended habit is to review your connectors regularly and remove any that have fallen out of use. Doing so serves two ends: the workspace stays organized, and it stays secure. To see what is currently configured, open the settings page in Claude Desktop or in Claude in your browser and click "Connectors" in the sidebar. A connector for a project that has ended is a good candidate for removal.